**Q: What do I pass to `new Client()` in the TypeScript MCP SDK?**

Two objects: the first gives your client's name and version, and the second holds options. With the TypeScript SDK for the Model Context Protocol (MCP), version 2.0.0 or higher, it looks like this:

```typescript
import { Client } from "@modelcontextprotocol/client";

const mcp = new Client(
  { name: "mcp-client-typescript", version: "1.0.0" },
  { versionNegotiation: { mode: "auto" } },
);
```

Here `mcp-client-typescript` and `1.0.0` describe the client program itself. The option `versionNegotiation: { mode: "auto" }` makes the client probe `server/discover` and fall back to the `2025-11-25` handshake, while the SDK's default mode is `'legacy'`. The command that starts the server is not a constructor argument. It goes to `StdioClientTransport`, which you then pass to `connect`.